Ama Juarez's error handler for setting up Claude's Slack access branches on the HTTP status alone, so every 403 shows users the same vague message. She wants to tell a missing permission from a disabled organization feature.

The status is shared by many causes, but the response body names the specific one. For Create Bundle in the beta Claude Tag API, which creates a named set of access Claude can use in a Slack channel or workspace, the precise code is the value of `error.details.error_code`. A 403 may carry `api_key_scope_missing` or `remote_sessions_not_enabled`, for instance, while a 400 may carry `bundle_limit_exceeded`. Her handler should switch on that field. It also needs a fallback path, since this endpoint, like any method, can return the general HTTP errors too.